A Claude Code session in a self-hosted environment can leave a `nohup` job running on the host and then go idle, at which point idle release would normally free it. To keep the session until such processes finish, have the host repeatedly touch a file and tell the runner about it with `--hold-idle-file`. This needs Claude Code v2.1.311 or newer. Run the runner under a dedicated non-root account, since under `root` the sessions could touch the file on their own. The feature belongs to the public beta for Team and Enterprise plans.